A university IT team runs a log forwarder that worked for months and now receives 401 on every call. An engineer remembers seeing 404 `Not found` when he once forgot the key entirely, and wonders why this failure looks different.

Anthropic's Compliance API separates the two cases. A missing key, or a key of a type it does not accept, usually yields a bare 404 `Not found`. A key of an accepted type, meaning a Compliance Access Key (`sk-ant-api01-...`) or a Console Admin API key (`sk-ant-admin01-...`), that fails to authenticate returns 401 Unauthorized, and this holds on every endpoint.

A 401 means the key is not recognized, has been deactivated, or has expired. Retrying the same request does not help. The engineer should re-enable or replace the key, then resend.